**Doing nothing for a few seconds, on request**

LibreOffice has just been opened and its window isn't ready yet, so the next click should be delayed. Claude can ask your application for such a pause, stating its length in seconds with a ceiling of 300.

```json
{ "name": "wait", "toolset_name": "computer", "input": { "duration": 10 } }
```

In the computer use toolset on the Claude API, `computer_toolset_20260801`, the action that holds off the next step is `wait`, and the length is given by its `duration` parameter.